**`sandbox.network.allowedDomains` and the Claude Code approval dialog**

`sandbox.network.allowedDomains` is an allowlist that needs no approval on its own when delivered through Claude Code server-managed settings, an organization's central configuration. It becomes part of an approval when the same delivered settings include an approved `sandbox.credentials` or `sandbox.network.tlsTerminate`, because both of those act on the allowlist. From then on, an administrator adding or removing one of its entries causes the security approval dialog to appear again.